An unavailable connector should not make a skill fail in Claude for Financial Advisors. The skill is meant to accept pasted or uploaded material instead, a design rule the contributing guide titles "Degrade gracefully." A separate rule concerns anything a client might end up seeing. A skill that produces such output has to state this in its own text and direct attention to the plugin's compliance check, `/compliance`.